# Session notes: delegating client-side fallback setup to Claude Code

A developer wanted refused Claude requests in a small Python tool to be retried on another model, and handed the setup to Claude Code with its `/claude-api` command:

```text
/claude-api add client-side fallback to this project, as https://platform.claude.com/docs/en/build-with-claude/refusals-and-fallback/client-side-fallback describes
```

Client-side fallback is beta SDK middleware that resends a refused request to the next model in a list. Installing it takes two steps, so the developer planned to look for two things in the resulting change.

**First, middleware on the client.** The Python class is `BetaRefusalFallbackMiddleware`, imported from `anthropic`. It takes the fallback models as a list of dicts, each with a `model` key.

**Second, calls through the beta Messages method.** The middleware handles the SDK's beta Messages methods, which in Python means calls such as `client.beta.messages.create`.

A correct result has this shape:

```python
from anthropic import Anthropic, BetaRefusalFallbackMiddleware

client = Anthropic(
    middleware=[
        BetaRefusalFallbackMiddleware([{"model": "claude-opus-4-8"}]),
    ],
)

response = client.beta.messages.create(
    model="claude-opus-5-5",
    max_tokens=1024,
    messages=[{"role": "user", "content": "What makes strcpy unsafe in C?"}],
)
```

Here `claude-opus-5-5` is tried first because the request names it, and `claude-opus-4-8` is the fallback because it sits in the middleware's list.

A teammate who maintained a Ruby tool asked whether the feature was limited to Python. It is not: the middleware ships in seven Claude SDKs, namely Python, TypeScript, C#, Go, Java, PHP and Ruby. The class name and code above are the Python form, and the middleware's names and options can differ by language.